**The `id` of an external key config**

`id` is the string that identifies a `BetaExternalKey`, the external key config returned by the Claude API's beta Create External Key endpoint (`POST /v1/organizations/external_keys`). It is a tagged ID that begins with `ekey_`, such as `ekey_01SDCCSbTxrXDpWc1phhtcfK`. There is one exception: on Claude Platform on AWS, the identifier can be the ARN of an AWS KMS key.